A baseline of Claude model tiers covers several effort levels per tier, not just the default, and plots score against spend. The resulting curve decides whether a multimodel strategy, such as an advisor or an orchestrator, belongs in the workload. One is added only if the curve shows a gap that effort can't close. The suite is then run again, and the multimodel configuration has to beat the single model's whole curve.